Handling different compliance requirements without rebuilding core systems is one capability that an Anthropic case study credits to a service for fintechs. The same service is said to analyze businesses and individuals in depth with bank-grade accuracy, run counterparties through complex decision trees, and monitor transactions along multiple dimensions. It is Parcha's extension of the Claude Agent SDK, built to apply the SDK's functionality to any standard operating procedure that a fintech follows.